`getCloudRecordingStatus()` returns the current cloud recording status in the Zoom Video SDK for Web. It is called on the recording client from `client.getRecordingClient()`, and the Zoom plugin's recording guide compares its result with three `RecordingStatus` values imported from `@zoom/videosdk`: `Recording`, `Paused` and `Stopped`.

```javascript
import { RecordingStatus } from '@zoom/videosdk';

const status = recordingClient.getCloudRecordingStatus();

switch (status) {
  case RecordingStatus.Recording:
    console.log('Currently recording');
    break;
  case RecordingStatus.Paused:
    console.log('Recording paused');
    break;
  case RecordingStatus.Stopped:
    console.log('Not recording');
    break;
}
```